**How does the ai-governance-legal plugin record who on our side owns what, and who gets pulled in when something comes up?**

That information goes in the Governance team and escalation section of the plugin's practice profile template, found in Anthropic's claude-for-legal repository. Three fields come first: the team, the vendor relationship owner who manages AI vendor contracts, and the AI risk owner (CISO, CPO, GC or a dedicated role).

An escalation matrix follows, stating who handles an issue, who it escalates to and when. It covers six issues: new use cases at the standard tier, the elevated tier and the high tier, vendor AI incidents, regulator inquiries, and employee AI misuse.